A grant writer included the text of a connected document in his message and asked Claude to check the studies it cites. Claude stopped to request permission for a citation link, although the link was plainly in what he sent.

In **Manual** mode of a Cowork task on your computer, how a link arrived matters. Claude asks before fetching a link that is only in a connected document whose text is part of your message. The same goes for a link that is only in a quote, a comment, or page data added to your message.

He can check the address shown and select **Allow once**, or type or paste the links into the message box himself, up to 100 per message. This covers the latest Claude Desktop version; earlier versions, cloud tasks, and deployments with an organization's own model provider can differ.